**Questions and answers on `anthropic_rbac_group_member` in the Anthropic Terraform provider**

The Anthropic Terraform provider (`anthropics/anthropic`) is beta pre-release software. Its `anthropic_rbac_group_member` resource ties a User, named by `user_id`, to an RBAC Group, named by `rbac_group_id`.

*Does the group ID have to be written out by hand?* The documented example avoids that by reading the ID from an `anthropic_rbac_group` resource, while the User's ID is a quoted sample string with the prefix `user_`:

```terraform
resource "anthropic_rbac_group_member" "example_rbac_group_member" {
  rbac_group_id = anthropic_rbac_group.example_rbac_group.id
  user_id       = "user_01WxYzAbCdEfGhJkMnPqRsTu"
}
```

*What happens if that block is edited to name a different User?* The existing resource is destroyed and a new one is created, because `user_id` does not support in-place updates. Editing `rbac_group_id` to name another group triggers the same replacement.

*How can a configuration tell when the User joined the group?* The read-only attribute `created_at` reports the time at which the User was added, as an RFC 3339 timestamp held in a String.

*Which other values can be read?* Two more read-only Strings are exposed. The User's email is in `email`, and the User's ID is in `id`.

*Can a membership that already exists be imported?* Yes, import is supported, and the `terraform import` command can be used for it. Although the `id` attribute holds the User's ID, the import identifier has two parts, the group ID and the User ID, separated by a slash:

```shell
terraform import anthropic_rbac_group_member.example_rbac_group_member '<rbac_group_id>/<user_id>'
```